Harvest season at a vineyard produces hundreds of bin weights, and the Go service that tracks them exposes one reading at a time as a tool. The developer would like a script run by Claude to fetch those readings itself.

Programmatic tool calling on the Claude API covers this. In the Go SDK its field is `ToolParam.AllowedCallers`, a `[]string` that names the caller, for example `[]string{"code_execution_20260120"}`. Setting the field is only part of the setup: the code execution tool `CodeExecutionTool20260120Param` must appear in the same `Tools` slice.

```go
Tools: []anthropic.ToolUnionParam{
    {OfCodeExecutionTool20260120: &anthropic.CodeExecutionTool20260120Param{}},
    {OfTool: &anthropic.ToolParam{
        Name: "get_bin_weight",
        // Description, InputSchema
        AllowedCallers: []string{"code_execution_20260120"},
    }},
},
```

No beta header is involved. Pending calls arrive as a `ToolUseBlock`, and the request that answers one must pass the container id or the API rejects it.